**Feature-flag fetching on providers, gateways, and VS Code**

Feature-flag fetching is how Claude Code gets the flags from Anthropic that turn some features on. Besides environment variables that disable it, these kinds of session skip it:

- A session on a third-party provider, such as Amazon Bedrock, Claude Platform on AWS, Google Cloud's Agent Platform, or Microsoft Foundry, unless a host platform that embeds Claude Code sets `CLAUDE_CODE_PROVIDER_MANAGED_BY_HOST`.
- A Claude apps gateway session.
- A session started by the VS Code extension while VS Code's telemetry setting is off.